**Shell commands that fire around tool calls**

When a shell command supplied by a plugin runs just before or just after one of Claude's tool calls, or at another point in the Claude Code lifecycle, the component behind it is a hook. The Claude Code sandbox doesn't contain it: hooks are executed outside the sandbox. A command hook also isn't limited to a reduced set of rights, since it is a shell command holding the full permissions of your user account.